Entries to a film festival arrive as PDF forms, and the festival's developer gives Claude a helper called `analyze_form.py`. The instructions name the file without saying whether Claude is supposed to execute it or study its code.

In an Agent Skill, the Claude Platform package of `SKILL.md` instructions and bundled files such as scripts, the instructions should make that distinction clear. There are two wordings for two intentions:

- **Run the script**, the most common case: "Run `analyze_form.py` to extract fields"
- **Read it as reference**, for complex logic: "See `analyze_form.py` for the field extraction algorithm"

For most utility scripts, execution is preferred because it is more reliable and efficient. Processing festival entries requires the extracted fields, so the first wording fits. The second would suit a task in which Claude has to understand the extraction algorithm itself.